**Getting a Datadog dashboard's widget queries**

Reading the queries behind a Datadog dashboard's widgets requires its ID, a short alpha string like `abc-def-ghi` found in the URL rather than in the title. With that ID, `GET /api/v1/dashboard/{id}` gives back the complete JSON with `widgets[]`. The list call, `GET /api/v1/dashboard`, provides lightweight summaries in `dashboards[]` instead. Building a new dashboard needs a `title`, a `layout_type` of `ordered` or `free`, and a `widgets` array; the datadog-api skill in Anthropic's claude-tag-plugins repository sends these to `POST /api/v1/dashboard`.